The example workflow in the scvi-tools skill of Anthropic's Bio-Research plugin opens with three commands. The first validates `raw.h5ad`, the second prepares it as `prepared.h5ad` with `--n-hvgs 2000` (HVG stands for highly variable gene), and the third trains an scVI model with `results/` as its output location. Each command passes `--batch-key batch`.

```bash
python scripts/validate_adata.py raw.h5ad --batch-key batch --suggest
python scripts/prepare_data.py raw.h5ad prepared.h5ad --batch-key batch --n-hvgs 2000
python scripts/train_model.py prepared.h5ad results/ --model scvi --batch-key batch
```